Sometimes a counterparty's clause sits so far from the team's position that small, targeted edits would be harder to follow than a new draft. Only then is replacing the entire clause allowed, and the cover message sent with the redline should disclose it, explaining that the section was replaced instead of marked up because the changes were extensive, and offering to walk the other side through the delta. Claude receives this exception, with its disclosure requirement, from the nda-review skill in Anthropic's commercial-legal plugin.